A customer success specialist has just inherited forty accounts from a colleague who changed teams. For each one he needs to find the right record, see what it is linked to and learn how it has changed over time. The company's customer data lives in Day AI, an AI-Native CRM with a Connector that gives Claude direct access to that data.

The Connector's listing in the Claude marketplace names four search and lookup tools: `keyword_search`, `search_related_objects`, `read_object_history` and `web_search`. Going by the names, the first three line up with his needs, namely searching by keyword, finding related objects and reading an object's history. The fourth, `web_search`, is named for searching the web. The listing gives these tool names without parameters or further description.